`agent_token` is the `type` of the `auth` field that an agent's MCP server entry can carry in self-hosted Claude Managed Agents. It makes the server send an agent identity token, a short-lived signed JWT that names the agent.

```yaml
mcp_servers:
  - type: url
    name: tickets
    url: https://mcp-gateway.example.com/tickets
    auth:
      type: agent_token
      audience: https://mcp-gateway.example.com
```

Every tool listing and every tool call gets a newly signed token. It travels as `Authorization: Bearer <token>`, taking the place of a vault credential.